**Refactoring walkthrough: from an API key to Entra ID tokens in the Python Foundry client**

A service calls Claude in Microsoft Foundry with an API key and now has access to Claude Mythos 5.1. The Mythos models on Foundry (`claude-mythos-5-2`, `claude-mythos-5-1`, and `claude-mythos-5`) have limited availability, run only hosted on Anthropic, and are called with Microsoft Entra ID tokens. Claude Mythos Preview is a separate research preview for invited Foundry customers.

The client before the change:

```python
import os
from anthropic import AnthropicFoundry

client = AnthropicFoundry(
    api_key=os.environ.get("ANTHROPIC_FOUNDRY_API_KEY"),
    resource="example-resource",
)
```

One step happens outside the code: Entra ID authentication has to be enabled for the Foundry resource. The two remaining steps are to obtain an access token from Entra ID and to send it as `Authorization: Bearer {TOKEN}`. With the Python SDK, the code builds a token provider using `azure.identity` and hands it to the client.

```python
from anthropic import AnthropicFoundry
from azure.identity import DefaultAzureCredential, get_bearer_token_provider

token_provider = get_bearer_token_provider(
    DefaultAzureCredential(), "https://ai.azure.com/.default"
)

client = AnthropicFoundry(
    resource="example-resource",
    azure_ad_token_provider=token_provider,
)

message = client.messages.create(
    model="claude-mythos-5-1",
    max_tokens=1024,
    messages=[{"role": "user", "content": "Hello!"}],
)
print(message.content)
```

The `api_key` argument is gone and `azure_ad_token_provider` has taken its place, while `resource` stays. Replace `example-resource` with the real resource name. The `model` value is the deployment name, so a custom name goes there if one was chosen. After the change, access can be managed through Azure role-based access control (RBAC) and the organization's identity management.